No model response follows when a client stops a subagent that was waiting on a tool call in Claude Managed Agents (beta). The model is not sampled, so code should not wait for the subagent to comment on the interruption. What does follow a `user.interrupt` against a child thread in `requires_action` is a re-emitted `session.thread_status_idle` event with `stop_reason: end_turn`. For threads inside a dynamic workflow run, different interrupt rules apply and this sequence should not be assumed.